**What `configs` accepts on `browser_toolset_20260801`**

`configs` maps member tool names to settings in the Claude API's browser use toolset. Its keys must be member names, and each value may contain only `enabled` and `defer_loading`. Two further rules look at the members together: all enabled members must agree on `defer_loading`, and at least one member must remain enabled. Violating any of the four rules returns `invalid_request_error`. This entry disables one member and satisfies them all:

```json
{
  "type": "browser_toolset_20260801",
  "configs": { "zoom": { "enabled": false } }
}
```